Freeing context window space by dropping old reasoning has a price for anyone using prompt caching on the Claude API: the cache is invalidated at the spot where thinking blocks are removed. Leaving those blocks in place has the opposite effect, since the cache survives, hits remain possible and input tokens cost less. Developers choose their side of this trade-off with the `keep` parameter, which sets how many recent assistant turns retain thinking under `clear_thinking_20251015`, the thinking block clearing strategy of beta context editing (header `context-management-2025-06-27`).